A high-school robotics teacher has just cloned a Minecraft agent workshop onto her laptop and has no wish to chase installation errors before the session starts. The workshop is Agent Battle, a 45-minute exercise on Claude Managed Agents in the anthropics/cwc-workshops GitHub repository, where a cloud agent drives a local Minecraft bot.

The repository includes a Claude Code command for her situation, `/cwc-setup`, defined in `agent-battle/.claude/commands/cwc-setup.md`. It covers the whole workshop stack: dependencies, the Minecraft server, the bot and the relay. Its instructions give Claude one job, which is to take a participant from a fresh clone to the `▸ ready` state with no manual debugging on the participant's part. Claude is also told to be adaptive, because "every machine is a little different."